Dependency updates and outside contributions are piling up unmergeable in the open source project Sanna maintains, all missing a required check.

The pull request review crew (`pr-review-crew` in anthropics/claude-quickstarts) skips Dependabot's pull requests and those from forks, and its recount job, which counts approvals again, skips them too. With `review-crew / people` required, they never get the check from the crew. They need an admin to merge them, or a ruleset exception for those authors.

There is a gap Sanna should know about. With GitHub Actions as the check's source, a fork can pass it with a job of that name in a workflow in its own commits, unless her Actions settings hold its runs for approval. The hard gate, where `gate.yml` moves the check to her own GitHub App, stops that.